**Q: I've never really used Claude. People in my office talk about projects and artifacts and I just nod along. Is there a course that starts from zero and gets me to that stuff?**

Claude 101 on Claude Academy covers that path. It teaches how to use Claude for everyday work, opening with your first conversation and effective prompting. From there it extends to projects, artifacts, skills, and connected tools, so the two features your coworkers mention are both included. If you work on a campus, you will find Claude 101 among the three "Start here" courses in the Claude for higher education collection, next to AI Fluency for educators and AI Fluency for students.